# Troubleshooting: Claude can't find one of my other sessions in Claude Desktop

**Background.** In the Code tab of Claude Desktop, Claude can list your other sessions, read what each has been doing, send messages between them, and rename or archive them. You ask in plain language, for example "which session touched the auth refactor?" or "what did the API session conclude?"

**Symptom.** You ask about a session you know exists, and Claude's list leaves it out.

**Cause 1: the desktop app doesn't run that session.** Claude sees only local, SSH, and WSL sessions in the Code tab. Cloud sessions are invisible to it, and so are sessions you started from the terminal CLI or the VS Code extension, even when they sit in worktrees of the same project. To reach a terminal session, use cross-session messaging, a separate feature that lets Claude message your other Claude Code sessions, terminal sessions included.

**Cause 2: it's the session you're typing in.** Claude never lists the session you're asking from. Suppose you have nine terminal worktrees open and two desktop sessions. Claude, answering in one of the desktop sessions, reports exactly one session: the other desktop session.

**Cause 3: the session hasn't been active lately.** By default, Claude sees the 20 most recently active sessions, so an older one can fall outside the list.

**Cause 4: the session is archived.** Archived sessions are skipped unless you ask for them, so say in your request that you want them included.